File expiry in the Claude Files API has a direct effect on messages: a message that references an expired file fails. In the Anthropic Java SDK (2.56.0 or later, no beta header), the expiry is set at upload with `expiresInSeconds`. The block below, built from an upload's `FileMetadata` named `temporary`, causes its message to fail once that file has expired.

```java
DocumentBlockParam doc = DocumentBlockParam.builder()
    .fileSource(temporary.id())
    .build();
```